Before connecting anything to Claude, a software tester likes to know exactly which functions it adds. She is considering a plugin for her medical records and wants to see that list first.

The plugin is Health Data Avatar (HDA), which connects Claude to a user's health history. Its Claude marketplace listing shows two tools, the named functions that the plugin provides to Claude:

```
get_files_manifest
get_file_transcript
```

The first name, `get_files_manifest`, is plural and refers to a manifest of files, while `get_file_transcript` refers to the transcript of a file. The listing gives only these names, with no parameters or return formats. It does say separately that HDA parses medical files and that users can review and edit the transcriptions anytime and compare them with the originals.